**Questions and Answers: Queries, Dashboards and Context in the Mixpanel Connector**

*What is the Mixpanel connector, and where is it listed?*
It is a connector that appears in the Claude marketplace on claude.com. It allows users to query, analyze and manage their Mixpanel data directly in Claude, through a set of tools, which are named operations that Claude can use.

*Which tools relate to queries?*
Two have Query in their names: Get-Query-Schema and Run-Query.

*Is there a tool for reports?*
Yes, one. It is called Get-Report.

*What does the connector offer for dashboards?*
Dashboards have three tools. List-Dashboards takes the plural form, while Get-Dashboard and Create-Dashboard take the singular. Within the group of query, report, dashboard and replay tools, Create-Dashboard is the only one whose name begins with Create.

*Which tool is named for replays?*
Get-User-Replays-Data. Counting it together with the two query tools, the report tool and the three dashboard tools gives seven tools for queries, reports, dashboards and replays.

*What does the listing say about using Mixpanel data with other material?*
The marketplace listing describes Mixpanel as "persistent context" for Claude. Its claim is that, with this context in place, Claude can reason about a user's product data side by side with three other things: that user's code, documents and decisions.

*Does the listing limit that to one conversation?*
No. Its wording is that Claude can do this reasoning "across any conversation."